Which AWS option lets a browser or desktop agent choose from 11 Claude models? Its lineup for the browser and computer use toolsets in the Python and TypeScript SDKs has three Fable versions (5, 5.1, 5.2), three Sonnet versions (5, 5.5, 5.6), four Opus versions (4.8, 5, 5.5, 5.6) and Claude Haiku 5.5. Calls use the Messages API, and the feature is in beta. The answer is Claude Platform on AWS.